The nightly test rig at a furniture-assembly help service fires several identical attempts of each scenario at once to finish sooner. Its token bills look slightly better than those from real customers, who arrive one at a time with different problems.

Shared prompt caching is a likely cause. Claude Managed Agents applies caching itself, and concurrent sessions on the same task can read each other's cache entries.

Anthropic met this in its October 7, 2026 run of Claude Haiku 5.5, where five attempts per task ran side by side. The caching factor, meaning uncached token cost divided by cached token cost, was 1.9 on the counts as recorded. It was 1.7 when each session was priced alone, with each request's prior prompt as a cache read and its new tokens as a 5-minute cache write. Re-pricing the rig's sessions that way removes the cross-session sharing from the forecast.